**My background hook finished ages ago, but Claude Code just sat there until I typed something. Is that a bug?**

That is expected. An async hook is a Claude Code command hook with `"async": true`, which runs in the background while Claude keeps working. If the session has gone idle by the time the hook exits, the JSON response it printed is held until your next interaction, so nothing happens until you send something.

The exception is a hook you run with `asyncRewake`. When such a hook exits with code 2, Claude Code wakes the idle session right away instead of waiting for you. If you want a failing background check to get attention while you are away from the keyboard, an `asyncRewake` hook that exits 2 is the way to do it.